**My original setup token is long gone. Does that block rerunning setup for a domain correction? Also, what if the rerun errors out?**

It doesn't block you. On a Claude Enterprise MCP tunnel whose server certificate is issued by the setup component, the rerun that corrects a domain or ID needs no valid setup token. The exception is when you got a setup token for the correct tunnel from an Owner: setup then needs that valid token.

If setup fails, correct the setup error, and then repeat the same command or, with Argo CD, the sync. On Helm, new pods can't start between removing the stored domain and a passing setup run.

With a research preview tunnel in claude.ai, this applies only on release 3.0.0 or later.